One end customer can send Claude API traffic under a different customer's identity if your service trusts a client-supplied value for attribution. To prevent that, look up who is signed in and read the value from the record you keep for them. A single shared point in your stack, for instance a gateway or the wrapper around your API client, is where this user profile ID (the `uprof_` value) should be applied to outgoing requests.